**Fysigo in the Claude marketplace**

Fysigo is a plugin listed in the Claude marketplace. Its listing begins with an age restriction, "18+ only", so it is meant solely for users aged 18 and over. The plugin's purpose is to let a user run a Fysigo coaching practice from Claude. It does this through the Fysigo MCP connector, which is the link between Claude and Fysigo.

The listing names the parts of a practice that the plugin covers. Training programs come first, followed by clients and assignments. Next are peptide and supplement logs and schedules, which the listing describes as member-entered, meaning that members put them in. The remaining areas are sleep and recovery, workout logs, recipes and products. The scope therefore reaches beyond training programs into the records kept around them.

Two statements in the listing describe access. One concerns signing in: the user signs in to Fysigo once. The other concerns visibility, and the listing words it this way: "Claude only sees what you can see in the app." By that account, the signed-in user's own view of the Fysigo app sets the limit of what Claude sees. If a workout log or a recipe is not visible to that user in the app, the listing's statement means that Claude does not see it either.